**Q: Harness Loop has a "Verified" label on its marketplace listing. That means Anthropic built it, right?**

No. Harness Loop is made by Thinh Le, and the Claude plugin marketplace names it "Harness Loop by Thinh Le." Verified is the developer tier shown for Thinh Le, and it describes the developer's identity: in the marketplace's words, "Verified plugins come from developers whose identity Anthropic has verified."

Anthropic's part, as far as that label goes, is confirming who the developer is. Authorship of the plugin, with its five stage skills and five role agents for UI design, technical design, writing, review and verification, is credited to Thinh Le.